The Java LSP (Eclipse JDT.LS) plugin brings real-time code intelligence for Java to Claude Code through the Eclipse JDT Language Server. According to its Claude marketplace listing, that intelligence includes syntax error detection, code completion with Javadoc hovers, and semantic highlighting. Javadoc is Java's format for documentation comments, so the hovers present documentation alongside the completion feature.